Brief drafting is where record fidelity is tested most often, which is the reason the `brief-section-drafter` skill gives for restating two rules that govern every citation and quotation in advocacy drafting: quotes from the record must be exact, and a pinpoint cite must back the full proposition. The skill's wording is a repetition rather than the authoritative version. That version sits in the shared guardrails of `CLAUDE.md` for the litigation-legal plugin in Anthropic's claude-for-legal repository.